**Learning Claude through free courses**

Someone who wants guided instruction in using Claude, and a certificate of completion to show for it, can get both at no cost. Courses exist for everyday use of Claude and for more specific subjects: the API, Claude Code, and Cowork. They are offered at academy.claude.com under the name Claude Academy.